AWS STS, AWS Secrets Manager, Google Cloud's token hosts, `secretmanager.googleapis.com`, and the token URL of every OAuth credential are among the destinations that may have to be reachable outbound from a proxy machine. `oauth2.googleapis.com` joins them when a secret reference supplies a Google Cloud service account key. Which ones apply depends on the credentials in use: a cloud identity, a secret manager, OAuth 2.0 client credentials, or JWT bearer credentials. The component calling these services is the self-hosted Agent Proxy for Claude Code.